A client call that a student never writes up is invisible to the software that keeps the clinic's communications log. Anthropic's legal-clinic plugin acknowledges this limit and treats log hygiene, the habit of recording contacts, as a matter of clinic culture. The tool's part is confined to making logging easy, and enforcement is listed among the things it does not do. The skill in question is `/client-comms-log`, published in the claude-for-legal GitHub repository.